The Intercom MCP Server, listed in the Claude marketplace as the Intercom connector, provides six tools. Its listing gives their names in this order:

```
search
fetch
search_conversations
get_conversation
search_contacts
get_contact
```

Two of the names refer to conversations and two refer to contacts, while `search` and `fetch` carry no object in their names. The server as a whole gives AI tools access to Intercom customer data.